Aiwyn's tax engine is the system behind Aiwyn Tax, the Claude marketplace plugin previously named Column Tax that estimates federal and state taxes. The plugin's marketplace listing describes it as a "tax engine that's filed over 1 million returns". That count is the listing's own claim, and it refers to returns filed by the engine.